# Skipped entries in a scheduled task's History

**Skipped** is an entry in the **History** of a scheduled task (a prompt saved with a schedule) in Claude Desktop on third-party (3P). It appears when a locally run task has missed several scheduled times. Once the device wakes or the app opens, the task runs a single time, for the most recent missed time, and the earlier misses are grouped into one **Skipped** entry. For a recurring task, a missed time older than seven days gets no run and isn't listed.